**How the chief of staff agent worked through the hiring question**

Asked to assess hiring 3 senior engineers and save its insights to `hiring_decision.md`, the Claude Cookbook's chief of staff agent (Claude Agent SDK for Python, with the notebook set to Claude Opus 5.5) gathered context before producing anything. It began with Glob and Read, then handed work to a subagent, a separate agent with its own instructions and context. Bash and additional Read calls followed, and the report was saved at the end with Write. These steps are visible in the activity log printed during the final run.